**Five assumptions about evals, corrected**

Developers measuring prompts and models on the Claude API often carry these beliefs into their first eval.

*"A case that nothing passes must be a hard case."* A 0% pass rate across all variants points to a broken case more often than a difficult one. Submit the case's own reference solution to the grader. Each case is supposed to ship with at least one gold answer that passes, and a rejection shows that the eval needs repair.

*"A score well above chance proves the task is being solved."* Try a baseline that does nothing, or one that always picks the most common class. If it also lands well above chance, the cases contain annotation artifacts: cues like keywords, option order or question length. Part of the score then comes from those cues.

*"Our current model's answers make convenient gold for a comparison."* In a test of model A against model B, outputs from A must never be the references. Matching text that a model wrote rewards sounding like that model, which is different from being right.

*"Cryptic wording makes a case more challenging."* It changes what is measured. The score reflects skill at deciphering the prompt, so state the problem plainly and let the problem supply the difficulty.

*"More detail in the prompt is always better."* Detail can err in both directions. Omitting a required output, filename or format leaves the case under-specified. Spelling out a step-by-step procedure over-specifies it, because the model no longer has anything to decide.